**Q: Network team wants to close direct egress to Anthropic tonight. Our existing Claude Enterprise MCP tunnel was just switched to the HTTP forward proxy and the connection checks are green. Safe?**

Not on that evidence. The Verify connection checks, such as finding `relay authenticated` in the tunnel client's log, also pass when the client never received the forward proxy's address, because such a client connects straight to Anthropic. It looks healthy until the egress policy or your network team shuts the direct route, and then it loses its connection.

Have the team hold the direct route open until you run the tunnel client's `doctor` command, which shows how the client connects to Anthropic, and its check confirms that the client goes through the forward proxy.